A program manager named Caleb has a channel ready and the tracker connected, but he keeps deleting his draft. He wants Claude to keep a launch moving and can't find wording that gives it room without giving away the big calls.

In Claude Tag, an ongoing job is handed over with an ownership message posted in the job's channel. It states the goal, what Claude owns and what comes back to the person. An example:

"The goal: we launch on October 14 with no open blockers. You own keeping us unblocked until then. Read the tracker and these channels. When something is stuck, find out whether we need information or a decision. Get the information yourself. Bring me anything about scope, timeline, or a real trade-off, grouped twice a week."

Caleb swaps in his own date. Claude gathers missing information itself, while scope, timeline and trade-offs stay with him.